Financial institutions require compliance infrastructure to be in place before they will engage. According to an April 30, 2026 article in Anthropic's series "How startups build with Claude", that requirement explains why one startup included end-to-end provenance, full audit logging and siloed customer environments in its platform from the beginning. The company is Kepler, maker of Kepler Finance, a research platform on which analysts ask questions in plain English and Claude serves as the reasoning and interpretation layer.